Within an hour of a Claude product announcement, Oksana has requests from sales, design and facilities, all asking to be switched on today. She runs Claude Enterprise for a furniture manufacturer and has no rule yet for saying yes, no or later.

The rule comes from the first of three questions that a Claude Enterprise administrator re-runs for each new product: "Who gets it?" It replays the access decision made during the original rollout and has two parts. Oksana considers which groups' daily work calls for the product, and she considers in what phase of the rollout each of those groups should receive it.

A group whose everyday work fits the product can go in an early phase, while others wait. She then continues with the remaining two questions, "What does it carry?" and "Does it move risk?"